Dmitri, a freelance web developer, is about to paste his personal GitHub token into a Claude Code cloud session so that Claude can push a branch and call the GitHub API. He assumes the remote machine has no other way to act as him.

In an Anthropic-hosted environment, the GitHub proxy already handles this while keeping his real credentials outside the session's VM. It works in two ways:

* **Git operations**: the git client inside the VM uses a scoped credential. The proxy verifies that credential and swaps it for his actual GitHub token.
* **API requests**: calls from the built-in GitHub tools, and from the `gh` CLI under the `proxy-injected` placeholder, go out with his real credentials substituted.

The proxy serves API requests only for repositories attached to the session, and it rejects GraphQL requests.